Kofi wrote a script that files each message from Anthropic under the case it concerns by taking the first entry in its list of cases. One morning the script crashes because that list has no entries at all.

The data is valid. In the Claude API's beta Compliance API, `GET /v1/compliance/review/notices` (List Review Notices) returns notices with a `case_ids` field, an array of the IDs (`rvc_...`) of the cases that the notice is about. The array is empty when the notice is about the whole organization:

```json
{
  "case_ids": []
}
```

Kofi adds a branch that files such notices under the organization named in `organization_id`. He also loops over the whole array instead of taking the first entry, since `case_ids` can list more than one case.